Splitting a model ID on hyphens to work out its family became unnecessary on October 1, 2026, when the Claude Models API started stating the family directly. A call to `GET /v1/models/{model_id}` for Claude Opus 4.6 returned `opus`, the same value as for Claude Opus 4.5, and `GET /v1/models` carried the information for each listed model. A model outside every line got `null`. The field holding this value is `line`.